**One minute for evidence: the Helm log command for a compromised Claude Enterprise MCP tunnel**

Saving logs is the first task of the engineer who runs the tunnel stack, and the time limit is 1 minute. On a Helm install, this Bash loop does the job:

```bash
for p in false true; do
  (umask 077; kubectl logs -n mcp-tunnel -l app.kubernetes.io/instance=mcp-tunnel --previous=$p \
    --all-containers --prefix --timestamps --tail=-1 --ignore-errors --request-timeout=20s >> ~/tunnel-logs.txt)
done
```

The loop runs `kubectl logs` twice, once with `--previous=false` and once with `--previous=true`, which captures both current and previous container logs. Both passes append to `~/tunnel-logs.txt`, and `umask 077` keeps the file's permissions restrictive. The file can hold sensitive data, so copy it to a safe system. Don't let the copy delay stopping the stack once the Owner has archived the tunnel. If the copy has to wait, do it after the stop.

A few conventions determine how you adapt the command. They hold throughout the compromise response unless a step says otherwise:

* Helm commands assume `values.yaml` and the name `mcp-tunnel`.
* An install with a different install name uses that name in place of `mcp-tunnel` in each of its steps and commands.
* Argo CD and `kubectl apply` installs, Kustomize included, follow the Helm instructions wherever the tool has none of its own.
* Docker Compose commands run in the install's deployment directory.

Each further install or project needs its own file name. With two installs, for example, write the second one's logs to `~/tunnel-logs-2.txt`.